A two-person startup ships both a desktop research agent and a hosted version of it. Mateo, the lead engineer, fears that letting the agents pick up packaged instruction folders will require two separate designs plus handling for every imaginable setup.

With Agent Skills, the open standard built around `SKILL.md` files, the core integration is the same whatever the agent's architecture. Only the implementation details change, and they depend on two questions:

1. Where do skills live? A local agent can scan the filesystem, while a cloud-hosted or sandboxed one needs another discovery mechanism.
2. How does the model access skill content? It either reads the files directly or receives them through a dedicated tool or the prompt.

Mateo answers both questions for each product and builds only those paths. An implementer is not expected to support every scenario.